**What a client can see and control in a workflow run**

Dynamic workflows in Claude Managed Agents (beta, header `managed-agents-2026-04-01`) divide control between the agent, the server and your client. A workflow is a program that the agent writes; a workflow run is its execution, with agents working in session threads. Use this guide to match a wish to what the platform allows.

**You want a run started.** Starting belongs to the agent on the session's primary thread. Agents inside a run's threads cannot start runs, so runs never nest.

**You want a run ended.** No event that you send ends one. Send a `user.message` asking the agent to stop its runs. Archiving the session can also end them.

**You want one thread stopped.** Stopping a run's thread by its ID is not possible, and neither is archiving the thread while its run is open.

**You want to inspect the workflow.** Its code is hidden from the client, though you can ask the agent for the workflow. Also hidden are the tool calls that the agent uses to start and manage runs, and the result that each thread hands back to the workflow.

**You want to display run and phase labels.** The server cuts a run's or phase's `name` to 64 characters and its `description` to 256, so those lengths are the most that a display needs to hold.